"Classifier finished" reads the status update from a developer at a home internet provider. Her Claude-based script met its accuracy threshold on historical tickets, and the project manager asks why subscribers' outage reports are still being assigned by hand.

A script that classifies well is one piece of a larger setup. Proper integration of Claude ticket routing calls for architectural decisions about how the routing script fits into your greater ticket routing system. The main decision is how tickets reach it. Either the support ticket system sends a webhook event to a routing service (push-based, more web-scalable, public endpoint needed), or your code pulls the latest tickets on a schedule (pull-based, easier to implement, sensitive to pull frequency).

Her remaining tasks are to review the ticketing system's APIs, since the choice depends on them, and to wrap the script in a service.